The Compliance API setting of a Claude Enterprise parent organization decides whether the parent's own activities are recorded. While it is off, events that belong to the parent, such as members' sign-ins and group changes, go unrecorded, even if a linked Claude Console organization has the API on through Enterprise Frontier Safeguards (EFS). Turning it on at the parent starts activity recording for every linked organization. A key for the parent organization can then read the EFS organization's activities, including those from earlier.